**What should the authorization server's split metadata look like?**

*Could someone show a finished example for OAuth through a Claude Enterprise MCP tunnel? I'm also unsure whether to keep the code challenge line.*

Keep it: `code_challenge_methods_supported` must still include `S256`. Split metadata gives browsers one hostname and Claude a tunnel hostname, so for a route named `auth` an excerpt reads:

```json
{
  "issuer": "https://auth.abc123.tunnel.anthropic.com",
  "authorization_endpoint": "https://sso.example.corp/authorize",
  "token_endpoint": "https://auth.abc123.tunnel.anthropic.com/oauth/token",
  "registration_endpoint": "https://auth.abc123.tunnel.anthropic.com/oauth/register",
  "code_challenge_methods_supported": ["S256"]
}
```

Of these URLs, only `authorization_endpoint` sits outside the tunnel, because members' browsers load it. This content usually goes in `/.well-known/oauth-authorization-server`.